`anthropic.AnthropicBetaInlineTools2026_09_15` is the beta value that a Go program puts in `Betas` when it wants to alter the tool set of a running tool runner. The tool runner is the beta helper in the Claude API's Go SDK that automates tool use loops. With that value in place, `AddTools(tool)` adds a tool mid-run and `RemoveTools(tool)` takes one away.